After a folder reorganisation, an open-source maintainer's contributors keep pointing her Claude Code slash command at paths that lead nowhere. She wants the failure to help them work out why.

In Anthropic's claude-plugins-official repository, the plugin-dev plugin's command-development skill has a documentation-patterns reference whose error-message template handles a file that does not exist. It tests `[ ! -f "$1" ]`, where `$1` is the path given, reports that path, and adds likely causes and checks to run:

```markdown
if [ ! -f "$1" ]; then
  ❌ ERROR: File not found: $1

  The specified file does not exist or is not accessible.

  COMMON CAUSES:
  1. Typo in file path
  2. File was deleted or moved
  3. Insufficient permissions

  SUGGESTIONS:
  - Check spelling: $1
  - Verify file exists: ls -la $(dirname "$1")
  - Check permissions: ls -l "$1"

  Exit.
fi
```

The three suggestions line up with the three causes: a typo, a deleted or moved file, and missing permissions.